# Weak and Strong Wording in Agent System Prompts: A Comparison

The system prompt design guide in the agent-development skill of plugin-dev, the toolkit for developing Claude Code plugins, teaches style by setting rejected phrasings beside preferred ones.

**Voice.** The prompt addresses the agent in the second person. "You are responsible for...", "You will analyze..." and "Your process should..." are preferred. The guide rejects the third person ("The agent is responsible for...", "This agent will analyze...") and the first person ("I will analyze...").

**Specificity and concrete steps.** The first three rows below illustrate being specific rather than vague, and the last two illustrate giving actionable steps.

| Rejected | Preferred |
|---|---|
| "Look for security issues" | "Check for SQL injection by examining all database queries for parameterization" |
| "Show where issues are" | "Provide file:line references for each finding" |
| "Rate the severity of issues" | "Categorize as critical (security), major (bugs), or minor (style)" |
| "Analyze the code" | "Read the file using the Read tool, then search for patterns using Grep" |
| "Create tests" | "Generate test file at test/path/to/file.test.ts" |

**The same weakness at the scale of a whole prompt.** Three common pitfalls repeat this vagueness in larger parts of a prompt. A responsibility such as "Be helpful" is not specific enough to guide behavior. A prompt that says only "Analyze the code and provide feedback" has no process steps, so the agent does not know how to analyze. An instruction to "Provide a report" leaves the output undefined, so the agent does not know what format to use.

The guide's summary names five qualities of effective system prompts: specific (clear about what and how), structured (organized in clear sections), complete (covering normal and edge cases), actionable (providing concrete steps) and testable (defining measurable standards). It offers its patterns as templates to customize for a domain and to iterate on based on agent performance.